Among the spans from all of your own services, the ones emitted by the Claude API can be isolated with a single filter. After you add an OpenTelemetry destination and run a request in a covered workspace, search your observability platform by service name. The attribute is `service.name`, and the value to match is `claude-platform`.